**Decision guide: which Claude product fits which legal task**

Anthropic's guide "Claude for the legal industry" names three Claude products that legal teams and law firms can use. Each is matched to a different kind of work, so the choice starts with where the task takes place.

**If the task is a conversation or a research question,** the match is Claude, which the guide lists for chat and research.

**If the task is matter-level work that spans files and apps,** the match is Claude Cowork.

**If the hours are spent in Word, Excel, PowerPoint or Outlook,** the match is Claude for Microsoft 365.

**If the task is administrative rather than legal,** Claude Cowork comes up again. Anthropic says businesses use Claude for the day-to-day knowledge work that fills the rest of the workweek, such as triaging email, prepping for meetings and drafting status updates. It describes Cowork as well suited to this multi-app, multi-step overhead, so that one tool can redline an NDA (nondisclosure agreement), clear an inbox and prep a deposition.

The legal work in question is wide. By Anthropic's account, teams use Claude for legal research, contract review and redlining, M&A diligence, matter management, privacy impact assessments, outside counsel oversight and regulatory monitoring.

Readers who need more detail before choosing will find that the guide walks through each product in turn. It also offers customer examples from across the legal industry and tips on rolling out Claude inside an organization.